**"Orchestrate subagents at scale with dynamic workflows" (Claude Cookbook, July 2026)**

"Orchestrate subagents at scale with dynamic workflows" is a Claude Cookbook recipe by Preston Tuggle and Jimmy Chan, listed under Claude Agent SDK and Agent Patterns. It triggers a dynamic workflow from the Claude Agent SDK. The workflow's task is to fact-check a report against its source documents, using verifier subagents and skeptic subagents that run in parallel.